Amazon Bedrock, Amazon Bedrock (bedrock-runtime), Claude Models on Google Cloud (Google managed), and Microsoft Foundry all support thinking, the Claude feature for reasoning through a problem before answering. On these four platforms, thinking is available through the Messages API, and it covers all models. The Messages API is the only API listed for thinking on them, and the feature has stable status on each.